**I'm new to SQL and my conversion rate query crashes whenever the bottom number is zero. How would Claude handle that with the Data Analyst plugin?**

The `sql-queries` skill in Anthropic's Data Analyst plugin (anthropics/knowledge-work-plugins) recommends two options for division by zero. One is to wrap the bottom number, the denominator, in `NULLIF(denominator, 0)`. The other is to use a safe division function specific to your SQL dialect; the skill names `SAFE_DIVIDE` as a function found only in BigQuery.

The skill's own funnel analysis query uses the first option for its conversion percentages:

```sql
ROUND(100.0 * SUM(step_2_start) / NULLIF(SUM(step_1_view), 0), 1) as view_to_start_pct
```

Here `SUM(step_1_view)` is the denominator, and `NULLIF` guards against the case where it equals 0.